"Stop ZDR" has a specific meaning for a platform whose end customer gets zero data retention (ZDR): move that customer's requests for models under the platform's ZDR terms to 30-day retention. Certain results in `programs.efs.status`, the status field shared with Enterprise Frontier Safeguards (EFS), call for this move. That field doesn't show every refusal, however, so the platform makes the same move whenever Anthropic tells it to.